A Python program that needs to call Claude with Google credentials, on the service Anthropic operates, starts by installing the latest SDK release with an extra: `pip install -U "anthropic[google_cloud]"`. That prepares it for Claude Models on Google Cloud (Anthropic managed). The program then imports and constructs the platform's beta client class, which is named `AnthropicGoogleCloud`:

```python
from anthropic import AnthropicGoogleCloud
client = AnthropicGoogleCloud()
```